A catering owner asks for seven people to phone. Her pipeline is modest, a few prospects look equally promising, and she wants to know whether she will really get seven and how close cases are settled.

The `call-list` skill in Anthropic's Small Business plugin takes the ranking from `lead-triage`, its scoring skill, and selects the top `--n`, the argument for how many leads to surface. It always selects exactly `--n` when that many leads exist, regardless of pipeline size, so she gets seven if she has seven. Ties go to leads with unanswered inbound signals. There is one fallback: if `lead-triage` reports flat scores, `call-list` presents that skill's CRM-fact ladder order instead and tells the owner it has done so.